Picture a developer's server filling up with hand-built GitHub tools for Claude: `get_repos`, `search_issues` and more, each needing its own schema and function. Covering repositories, pull requests, issues and projects multiplies the count, and every piece has to be written, tested and then maintained over time. This is the situation a developer faces without the Model Context Protocol (MCP), and it is the problem MCP solves.